**API calls from other tools fall outside Claude Code policy**

A developer who writes a script or uses some other tool to call the API isn't subject to the organization's Claude Code policy. Model restrictions such as `deniedModels` and permission deny rules don't follow the developer into that tool. The reason is scope: those controls are managed settings, and Claude Code is the only thing managed settings bind.